**Q: What does a full `mcpdo` session look like, start to finish?**

`mcpdo` keeps one MCP server connection open across calls, where the MCP Inspector's `--cli` mode would reconnect each time. You connect, address the connection with an `@` prefix, and disconnect:

```bash
mcpdo connect my-server
mcpdo @my-server tools/call --task start_job size:=large
mcpdo @my-server tools/call get_job_report
mcpdo @my-server logging/tail
mcpdo disconnect my-server
```

The `--task` call is task-augmented on a legacy connection (`legacy` is the Inspector's default protocol era for HTTP servers), and it blocks until the task finishes. The `get_job_report` line is an ordinary tool call. `logging/tail` is long-lived and keeps running until you stop it with Ctrl-C.